**I'm going through the Beautiful.ai MCP tool list before adding it to Claude. What are the "get" tools for pulling things back?**

The Claude marketplace listing for Beautiful.ai MCP, the connector for the Beautiful.ai plugin, shows seven retrieval tools, all prefixed with `get_`:

- `get_context`
- `get_presentation`
- `get_presentation_links`
- `get_presentation_theme`
- `get_slide`
- `get_slide_examples`
- `get_team_slide_template`

Three of the names center on a presentation: the presentation itself, its links and its theme. Three more center on slides: a single slide, slide examples and a team slide template. The seventh, `get_context`, is named for neither a presentation nor a slide.